**The Tunnels API (Claude API, research preview)**

The Tunnels API is a part of the Claude API that is in research preview and may change without a deprecation period. Requests to it need a beta header. It supersedes the Admin API endpoints at `/v1/organizations/tunnels`, which remain available during a migration window. Its Create Tunnel endpoint and the required header look like this:

```
POST /v1/tunnels
anthropic-beta: mcp-tunnels-2026-06-22
```